Fewer input tokens per request and a cheaper finished task are different outcomes on the Claude API. Once a policy manual or a set of tool schemas stops arriving inline, the model has to go and retrieve it, and those retrieval turns are billed. Anthropic's cookbook measured one case: a manual exposed through a tool only tied an explicit-cache-breakpoint setup on cost while scoring lower on accuracy. This family of changes is called progressive disclosure, and an eval comparing cost and quality before and after is what shows whether it pays on a given workload.